**Someone on my team suggested "cascading routing" for our Claude ticket classifier. What work does that involve?**

Two steps. First, organize your intents (the labels for what customers want) in a taxonomic tree structure, with broad categories near the root and specific intents below them. Second, create a series of classifiers at every level of that tree. Having a classifier at each level makes the cascade possible: the top-level one chooses a broad category such as Technical Issues, and that category's sub-classifier refines the result to something like Network Connectivity.

This design is worth considering on the Claude API once you have 20 or more intent categories. Multiple classifiers can increase latency, so Anthropic recommends the fastest model, Haiku (for example, `claude-haiku-5-5`).